A kiosk assistant at a community makerspace freezes whenever it connects to one particular server. Lena, the volunteer who wrote the client, traces the hang to a thumbnail: the file is an animation with an enormous number of frames, and her code tries to decode all of them.

The Model Context Protocol (MCP) specification, version 2026-07-28, anticipates this for the `icons` property, through which servers expose images for their tools, prompts, resources and implementations. Icon bytes are untrusted input, and consumers must be resilient against resource exhaustion attacks stemming from oversized images, large dimensions or excessive frames, for example in GIFs. Consumers MAY set limits for image and content size.

Resilience is required, while size limits are a permitted way to help achieve it. Lena can cap content size and image size, and make sure that a many-frame file cannot stall the client.